A reply that opens conversationally before reaching the summary includes text that nobody asked for. Restricting the output to the answer alone matters most when the prompt gives no other instructions, according to the Claude Cookbook guide "Summarization with Claude". In its multi-shot example, a prompt with sample summaries attached and sent to `claude-sonnet-5-5`, the guide handles this with three words placed after the document text: "Do not preamble."